Depreciation on fixed assets, amortization of prepaid expenses, and cash receipts and disbursements up to month-end all get recorded on the first business day of the new month under the checklist in Anthropic's finance plugin. That day also includes accruing accounts payable for goods or services received without an invoice, finishing the bank reconciliation against the final statement, posting intercompany transactions with counterparty confirmation, and checking that every sub-ledger module has finished period-end processing. Payroll entries are posted too, with a payroll accrual when the pay period straddles month-end. The `close-management` skill in knowledge-work-plugins labels this stage Close Day 1 (T+1).